**Q: I'm new to this and want Claude to keep working through a task with tools. Is the regular client SDK the right level, or is there something that supplies the runtime for me?**

There are two levels of tooling. The `ant` CLI, Anthropic's client SDKs, and its framework libraries are for calling the Claude API yourself: your code sends each request and handles each response. Claude Code, the Claude Agent SDK, and Claude Managed Agents work at a higher level. They provide the agent loop, tool execution, and the runtime. For a task where you want those pieces supplied, start with the higher-level products. Choose the CLI, a client SDK, or a library when you want to manage the individual requests and responses.